**Q: I just got access to Claude Desktop through my agency's Claude for Government deployment. What are the different modes I'm seeing, and which one do I pick?**

The Claude Desktop application in Claude for Government gives you three ways to work with Claude. Chat is for simple conversations, such as asking a question or talking through a draft. Cowork is for longer tasks and works with a local workspace folder, so it suits work that spans several files on your computer. Code is for software development. Pick by the shape of the task: a quick exchange goes to Chat, extended work on a folder of documents goes to Cowork, and programming work goes to Code.